**Watching many repositories without starting scans by hand**

Henrik leads application security at a large retailer with dozens of repositories. His workaround is a calendar reminder asking each team to open Claude Code and run a scan, and half the teams skip it. He would prefer a service that keeps watch for him.

The managed Claude Security product is built for that. It is a hosted scanning service that monitors connected repositories, and it is available on the Enterprise plan.

The similar name can mislead. The Claude Security plugin for Claude Code is a different thing: someone runs it in a session, from a shell, or as a GitHub Actions job. The managed Claude Security product is the hosted option, and it is also the one to choose for running scans on Claude Mythos. Henrik's organization needs the Enterprise plan to use it.